# The runner egress rule

Self-hosted Claude Code runners that use the self-hosted Agent Proxy (public beta) operate under an outbound network rule called the runner egress rule. It permits the runner's user one destination: the proxy's address, on the proxy's port. DNS is not allowed, and calls to the Anthropic API therefore travel through the proxy as well. You give the runner a hosts entry for the proxy's host.

## Two places to enforce it on a VM

For a runner that runs directly on a VM, a network firewall outside the machine, such as your cloud's, is the main control when you have one. It should let traffic out only to the proxy and to hosts that the VM's own services need, a secret manager being one example. For as long as direct access to the Anthropic API is open, it allows the Anthropic API too.

The second place is the VM itself, where nftables applies the egress rule. This is a second layer behind a network firewall, or the only layer when there is none. It matters because a cloud firewall can leave the cloud's own DNS resolver and metadata server reachable. Three more changes belong on the VM: block the `smc` and `rxrpc` kernel modules, turn off Multipath TCP, and turn off the kernel's own DNS lookups.

## What the rule has to cover

The rule applies to IPv4 and IPv6 alike, and it includes the runner itself. Inbound connections to the runner need limits as well. Loopback is allowed, with one exception: a local DNS resolver, or any other local service that forwards traffic, must not be allowed.